**Briefing: the Microsoft Learn MCP Server in four questions**

**What does the server do?**
The Claude marketplace listing for Microsoft Learn says that the Microsoft Learn MCP Server enables clients "to bring trusted and up-to-date information directly from Microsoft's official documentation." An MCP (Model Context Protocol) server supplies tools to a client, which is the AI application that calls them. In this case the information comes from the documentation that Microsoft itself publishes.

**Which clients can use it?**
The listing describes the clients as being "like GitHub Copilot and other AI agents". GitHub Copilot is the client named in that description, and the wording extends to AI agents beyond it.

**How is it reached?**
The Microsoft Learn MCP Server is a remote MCP server rather than a local one. For its connection with clients it uses streamable HTTP.

**What tools does it provide?**
There are three, with these exact names:

```
microsoft_docs_search
microsoft_docs_fetch
microsoft_code_sample_search
```

Each name is written in lowercase with underscores and starts with `microsoft_`. The first two refer to docs, and the third refers to code samples.

In summary, the Microsoft Learn MCP Server is remote, uses streamable HTTP and offers three tools. By the listing's account, it gives GitHub Copilot and other AI agents a direct route to Microsoft's official documentation.